A scope can be out of reach in two ways in the beta for signing in with Claude. The app may not be permitted to use it, which the PAR (pushed authorization request) or token endpoint reports, and which is solved on the **Permissions** tab or by dropping the scope. Or the person may not have approved it: someone who approved `openid` and `offline_access` hasn't granted `email`, so a refresh asking for `email` fails until `scope` is left out or limited to approved values. Both failures come back as `invalid_scope`.